The value `2026-10-21` appears in the example curl request that removes a User from an RBAC Group through the Claude API. It is the string passed in the `anthropic-version` header:

```bash
-H 'anthropic-version: 2026-10-21'
```

Remove RBAC Group Member, called as `DELETE /v1/organizations/rbac_groups/{rbac_group_id}/members/{user_id}`, treats this header as optional. The endpoint serves Claude Enterprise organizations only and excludes groups provisioned by an identity provider (source type `"scim"`), whose membership the API cannot modify.